**Model-organism genomes in the nextflow-development skill**

The nextflow-development skill in Anthropic's bio-research plugin auto-suggests reference genomes for several model organisms when it prepares GEO/SRA data for nf-core pipelines. For Drosophila melanogaster (fruit fly) it suggests BDGP6, and for Caenorhabditis elegans it suggests WBcel235. Danio rerio (zebrafish) is paired with GRCz11, and Arabidopsis thaliana with TAIR10. These four are part of a longer list held in `scripts/config/genomes.yaml`.